So that members of an organization can ask again for a directory connector that was blocked, the organization's Connector Request Block on that connector is removed. Anthropic's beta organization API does this for one connector at a time, identified by its `directory_connector_id`:

```
DELETE /v1/organizations/connector_request_blocks/{directory_connector_id}
```

The endpoint that handles this removal is Delete Connector Request Block.